A lawyer is leaving a law firm, where she drafted briefs and handled discovery, to join a company where she will oversee many disputes. She wants to know how setup differs between the two jobs. In the litigation-legal plugin of Anthropic's anthropics/claude-for-legal repository, the `cold-start-interview` skill routes the practice profile's structure by role. The firm associate path, which fit her old job, covers case work: matter context, case theory and pivot fact, a seed brief in house style, and eDiscovery/privilege-log setup. The in-house path, which fits her new one, covers a portfolio of matters, outside counsel oversight, reserve methodology and board/audit reporting. She selects her role in Part 0, the interview's opening step, and Claude then walks the sections for that role.